**Turned away on the first call**

Ruben is building an agent for his landscaping crew's scheduling, and the very first request is refused as though the service won't let him in. The status code is 401.

For a 401 or 403 from the Claude Managed Agents API, the troubleshooting list in the launch-your-agent Claude Code skill names three causes: the API key isn't in `.env`, the key was mistyped, or there is a billing issue. In this skill, `.env` is the file that holds the `ANTHROPIC_API_KEY` value.

The fix it gives has three steps: correct `.env`, re-`source` it, and retry once. The skill loads the file like this:

```bash
set -a; source .env; set +a
```

Ruben should edit the key in the file itself. The skill's hard rule is that the key never lands in the chat or an exported transcript, and that a key which does should be rotated.